**The data directory in the freeform breakout of Anthropic's Agent SDK workshop**

Anthropic's Agent SDK workshop, kept in the repository anthropics/agent-sdk-workshop, includes a freeform breakout. Its data directory, `02-breakouts/freeform/data`, contains no data when a participant first opens it, and this is deliberate. Participants drop in their own JSON files, and those files feed the tool categories that they enable.

A tool category is a named group of tools that can be enabled in the breakout. Data is described for six of them: `knowledge`, `schedule`, `support`, `ops`, `code` and `memory`. They get their data in three different ways.

Four categories read JSON files that the participant places in the directory: `knowledge`, `schedule`, `support` and `ops`. Each expects particular file names and a particular shape inside each file. The `ops` category has the largest set, with three files named `services.json`, `alerts.json` and `runbooks.json`.

The `code` category is the first exception. It takes no JSON from the freeform data directory. A participant who enables `code` points `DATA_DIR` at an actual code directory instead.

The `memory` category is the second exception. Its file, `memory_store.json`, is created automatically at runtime, so nobody has to write it in advance.

In practice, the preparation depends on the categories chosen. Someone who enables `ops` and `memory` writes the three operations files and leaves `memory_store.json` to appear at runtime. Someone who enables only `code` writes no JSON and sets `DATA_DIR` to a directory of code.